# Anatomy of the ip-legal trademark clearance memo

In Anthropic's claude-for-legal repository, the `/ip-legal:clearance` skill of the ip-legal plugin defines a fixed template for its first-pass trademark memo. The document begins with the work-product header taken from the `## Outputs` section of `~/.claude/plugins/config/claude-for-legal/ip-legal/CLAUDE.md`. Its title is "Trademark Clearance — First Pass (NOT AN OPINION)". A disclaimer follows, explaining that a "no obvious conflicts" result does not mean the mark is clear, and then a GREEN, YELLOW or RED triage result with one sentence of reasoning.

Six sections make up the body: Proposed mark, Knockout issues, Similar marks check, Confusion factors (flags for attorney review), Recommended next steps, and Citation verification.

Proposed mark records the exact mark, its type (word, design or composite), the goods or services, the Nice class numbers, the jurisdictions, and the confusion test applied (du Pont, Polaroid, Sleekcraft or other) with the reason it is the right one.

Similar marks check gives the sources searched with dates, the scope, and the adjacent word families swept, which are substitutes a competitor might choose when the direct mark is unavailable. Its table shows each mark's source, classes and goods or services, owner, status, first use and why it matters.

Confusion factors assigns each factor a one-line flag and a direction: toward conflict, against conflict, or mixed. The template's eight rows are similarity of marks, similarity of goods or services, channels of trade, consumer sophistication, strength of prior mark, intent, actual confusion, and likelihood of expansion.

Citation verification comes last. It requires every case, registration number, statute and database result to be checked against the authoritative source before anyone relies on it.